# Shipping a hook together with a plugin, skill or subagent

Nadia builds internal tooling for Claude Code. She has a code-review subagent (a helper that runs tasks in an isolated context) and a check that only makes sense while that helper is working. She also has a bundle of extensions that colleagues install across projects, and she keeps asking them to paste hook JSON into their own settings.

Claude Code hooks, the automatic actions tied to lifecycle events, don't have to live in settings files. Three shareable extension locations accept them:

- A plugin's `hooks/hooks.json`: bundled with the plugin and active when that plugin is enabled.
- A subagent's frontmatter: defined in the subagent file and active while that subagent is running.
- A skill's frontmatter: defined in the skill file.

Nadia puts the review check in her subagent's frontmatter and moves the shared hooks into a plugin's `hooks/hooks.json`.